**Q: I have an idea for a fairly big change to the Model Context Protocol. Is there a formal channel for that, or do people just suggest things informally?**

There is a formal channel. Major changes to the Model Context Protocol (MCP) are proposed through Specification Enhancement Proposals, usually shortened to SEPs, which are the primary mechanism for that purpose. A SEP has two jobs: it gives a concise technical specification of the feature being proposed, and it gives the rationale, meaning the reasons the protocol should have that feature. So before writing one, be ready to describe precisely what the feature is and to argue why MCP needs it. The SEP index on the MCP docs site also links to a guide on submitting your own proposal.